**Is a leaked Claude API key really a big deal? It's just a string of characters.**

That string is a digital key to your account. A Claude API key is what enables access to the Claude API, and it behaves much like a credit card number: whoever obtains it and uses it runs up charges on your behalf, billed to your Claude Console account.

Leaks are often accidental. One of the most frequent causes is exposure in public code repositories or third-party tools. A developer commits the key in plaintext to a public GitHub repository without noticing, or types it into an outside tool, and that opens the door to unauthorized access and potential abuse of the associated account.